**Questions and answers: agents, permissions, and threats in MCP authorization**

*I build agents on the Model Context Protocol (MCP). Where is authorization for them discussed?*
In the MCP Authorization Interest Group (Auth IG), the only chartered venue for MCP authorization work. It is an Interest Group whose participants include security practitioners, identity-provider vendors, and MCP implementers.

*Does it deal with one agent acting for a user through other agents?*
Yes. Delegated and agentic access is in scope. The use cases include exchanging tokens on behalf of a user, reaching downstream resources, restricting a token's audience, and obtaining consent when the MCP client works through a chain of agents or tools. Much of this ground is shared with the Agents IG.

*Can I discuss limiting access to a single tool?*
That falls under scope and permission granularity. The group considers whether MCP servers should advertise per-tool or per-resource scopes, how they would do so, and how clients would request and display them. It also looks past scope strings to Rich Authorization Requests, structured denials, and remediation hints.

*What happens to attack patterns people report?*
The group keeps a catalogue of authorization attack surfaces, namely confused-deputy, token confusion, redirect handling, and audience mismatch, and uses it to inform MCP's Security Best Practices documentation. Three risks lie at its boundary with the Security IG: issuer validation, account linking, and token-audience confusion.

*Do these findings reach the libraries I use?*
They are intended to. MCP SDKs ship the auth client implementations, so what the Auth IG learns should inform SDK Maintainers as they work on cross-SDK auth defaults and ergonomics.